**Heard the term "content preservation" in connection with Access Transparency. Is that routine backup, and does it happen silently?**

It is neither routine nor silent. Preservation is a rare step in which Anthropic keeps specific content beyond the standard retention window. One example is severely harmful content that a safety review has confirmed and that an ongoing investigation needs. The action is logged and visible to you as a `cmek_preserve` activity on your Compliance API Activity Feed. A human review ordinarily comes first, but the event is written in both cases, whether a human reviewer or an automated safety pipeline initiated the preservation. The record shows that your content's retention state changed, regardless of who changed it.